**Q: After moving to `anthropic` 1.x in Python, what type does `.with_raw_response` give me?**

It depends on the client. The `.with_raw_response` accessor returns the HTTP response wrapper for a call instead of the parsed result. In the 0.x releases of the `anthropic` Python SDK, that wrapper was a `LegacyAPIResponse` whether you used the sync or the async client. Version 1.x returns an `APIResponse` from the sync client and an `AsyncAPIResponse` from the async one.

Neither class is new to the SDK. `.with_streaming_response` was already returning them in 0.x, so the two accessors now share the same response classes, and `LegacyAPIResponse` is no longer what a raw call hands back.